**Why an earlier approval no longer holds**

Oliver tests a desktop app by letting Claude Code operate it through computer use, the feature in which Claude works with apps on his computer after he approves. He approved access in the morning, spent three hours in meetings, and found the approval gone. He suspected a bug.

The expiry is intended. Claude Code 2.1.335 (December 3, 2026) changed computer use approvals to end on a schedule:

- after 2 hours without computer use,
- after 30 minutes without it for the clipboard and system shortcuts,
- and always 24 hours after the approval was given.

Oliver's three idle hours passed the 2-hour limit, so he approves again. A 45-minute break would end only the clipboard and system shortcut approvals. Staying busy doesn't avoid the last limit, because the 24 hours count from the moment he approved.